The old credential behind a fitness-club group's overview dashboard lists one scope, `read:org_audit`. The developer plans to swap it for a new key that spans all organizations under the parent and needs to know which boxes to tick.

Under Centralized Management, where cross-organization Admin API keys are created on the API keys page of admin.claude.com, a key that replaces a `read:org_audit` key takes four scopes instead:

- `read:compliance_activities`
- `read:compliance_user_data`
- `read:compliance_org_data`
- `read:rbac_groups`

A key with Compliance API scopes needs a parent organization owner to create it. The parent organization must include a Claude Enterprise organization.

Those four scopes don't cover the dashboard's people tab. Reading members, invites, or custom roles also requires a key with `read:members`, created in each organization. The developer sets up both parts before deleting the old key.